Missing headers in generated configuration don't mean that an imported telemetry destination lost them. The request headers it sends to your observability platform, such as the platform's API key, survive an import of `anthropic_beta_telemetry_destination` with the Anthropic Terraform provider. Header values are never returned by the API, which is why the argument is left out. That argument is `headers_wo`, and bringing the headers under Terraform takes a single apply that sets it together with a new `headers_wo_version`.